The head of support at a pet-supplies store has one fear about letting an assistant answer "where is my order?" and "can I return this?": that it will answer without looking anything up, or tell a customer something was changed when nothing was.

The `customer-care` shopping flow handles such questions with `get_orders`, `get_order_status` and `search_policies`. The commerce-builder plugin for Claude Code, in the repository anthropics/commerce-agents, adds it through `/add-commerce-flow customer-care`, and the command lists three behaviors for the starter eval cases to pin. Order facts follow an order read, checked with `calls_one_of`. Policy answers follow a policy read. No change is claimed that no tool made. The cases are written into the project's `evals/` directory, and `/author-commerce-evals` later builds the full suite around the store's catalog.